**Read-only access to a single store through Subtotal**

Read-only access to one store is what a shopper gets by signing in with a retail account instead of an email address. The access covers just the store that the retail account belongs to. The other option is to sign in to Subtotal with an email. These are the two sign-in choices described in the Claude marketplace listing for Subtotal: For Shoppers, the plugin that connects Claude to a shopper's own purchase history.